T. Rowe Price Labs is the enterprise AI and data innovation hub of T. Rowe Price, the global investment management firm. The firm's AI leadership model, announced in August ahead of the September 10, 2026 Claude expansion, gives the hub a defined charge: evaluating AI and scaling it across the firm. T. Rowe Price's use of Claude, Claude Cowork and Claude Code runs under that same model.